Reviewing a pull request for a wedding-planning app's vendor-email drafter, a senior engineer notices that the Claude API access config holds a shortened Okta app ID followed by an asterisk. The intent was to admit exactly one backend app.

In Claude Platform's Workload Identity Federation, the federation rule's `match` block selects which Okta tokens are exchanged for Anthropic access tokens. For a service app using `client_credentials`, Okta sets the `sub` claim to the app's Client ID. To lock the rule to that app, `subject_prefix` takes the full Client ID with no trailing `*`:

```json
"match": {
  "subject_prefix": "0oa1b2c3d4e5f6g7h8i9",
  "audience": "https://api.anthropic.com"
}
```

The issuer alone cannot do this job, because service apps on one Okta authorization server share it. Omitting `subject_prefix` altogether matches every service app on that server.